Noticing that her Claude Ultra plan comes with a monthly amount of API credit, Adaeze, who builds internal tools for a logistics firm, figured she had a reserve for the weeks when Claude Code hit its weekly limit.

That reserve isn't available there. The monthly API credits included with the Max and Ultra plans can't be used in Claude Code or in the Claude apps. The restriction extends to usage credits, the feature that lets a subscriber continue after reaching plan limits, so the included monthly API credits can't be used for those either.

When Adaeze reaches her general weekly limit or her separate weekly limit for Fable, her choices on Ultra are to enable usage credits, to switch to a Claude Console account and purchase API usage credits, or to wait until her limits reset.